**`{"type": "ephemeral"}` for a cached PDF**

`{"type": "ephemeral"}` is the value given to `cache_control` to turn on prompt caching for a PDF in the Claude Messages API. The key belongs at the top level of the `document` block, as a sibling of `type` and `source` rather than inside `source`. Caching improves performance when one PDF is analyzed repeatedly.

```python
document_block = {
    "type": "document",
    "source": {
        "type": "base64",
        "media_type": "application/pdf",
        "data": pdf_data,  # base64-encoded PDF
    },
    "cache_control": {"type": "ephemeral"},
}
```